**Who can read an Access Transparency transparency log**

Read access to the transparency log comes from a key you may already hold. The log, in beta, is the signed, append-only record of Access Transparency events that Anthropic keeps for an eligible organization, and it is served through the Compliance API. A Compliance Access Key with the `read:compliance_activities` scope reads it, and that is the key and scope that the Activity Feed uses.

No permission exists for the log alone. If a key can read an organization's Activity Feed, whether it was issued for that organization or for its parent, it can read the entire log. That includes the event fields stored in entry bundles, which hold the serialized events that form the log's leaves.

Each request carries two headers, as all Compliance API requests do: `x-api-key` with the key, and `anthropic-version`. The organization must have the Compliance API enabled.

One request reaches one organization's log, and the level of the key determines how that log is chosen:

* With an organization-level key, the log is the key's own. `organization_id` can be left out, and if it is sent it has to name that same organization.
* With a parent-organization-level key, `organization_id` is mandatory on every request and names a single enrolled child organization.

Either the `org_...` tagged ID or the organization UUID works as the value.

Two statuses point at the key itself. A `401` reports an invalid, deactivated or expired key, and a `403` reports a key that is missing the required scope. Readers also share capacity: the log's endpoints count against the Compliance API's rate limit for each parent organization, and a `429` comes with a `retry-after` to honor. A `503` means temporary unavailability and calls for a retry with backoff. All of these arrive in the standard Compliance API JSON error envelope, even from endpoints that normally return text or binary data.